# Troubleshooting: a Claude Docs shortcut did something unexpected

Several Claude Docs shortcuts depend on where the cursor or focus is. Focus is the part of the doc that receives your key presses. Mac keys are given first, with Windows keys in parentheses.

**Tab indented my line, or jumped to another cell.**
Tab has more than one job. Its general use is moving between the title and the body, as is true of Shift+Tab. On a list line, Tab indents and Shift+Tab outdents; Cmd+] and Cmd+[ (Ctrl+] and Ctrl+[) do the same two things. Inside a table, Tab goes to the next cell and Shift+Tab to the previous cell. If you want to get out of the text altogether, press Escape.

**Cmd+Y changed my table when I wanted Redo.**
In a table, Cmd+Y (Ctrl+Y) repeats the last table action. Redo has a second shortcut, Cmd+Shift+Z (Ctrl+Shift+Z). Undo is Cmd+Z (Ctrl+Z), and Select all is Cmd+A (Ctrl+A).

**Option+Shift+C doesn't hide the comments.**
Option+Shift+C (Alt+Shift+C) hides or shows comments when focus is on one of the doc's own controls. Press Escape to leave the text, and then try the shortcut again.

**I can't reach the formatting toolbar.**
Press F6, Cmd+F6, or Option+F10 on Mac, or F6, Ctrl+F6, or Alt+F10 on Windows. These keys move to the formatting toolbar, or to the actions of the block the cursor is in. To aim for the toolbar, select some text first and then press Cmd+F6 (Ctrl+F6).